Step 4 of the k12-lesson-differentiation skill (Anthropic's anthropics/k12-teacher-skills repository) is the draft offer. The teacher chooses between a full classroom-ready set, meaning a teacher plan plus three tier documents that are editable and printable, and a quick draft. The options read "Go ahead and build it" and "Quick draft first". Claude poses this as its own question alongside anything asked before Step 2 (state, source lesson, learner needs), or alone when nothing else needs asking. The full set is the default: any reply that does not select or ask for the draft runs Steps 2–3 and goes straight to Step 5, the output step.